Two brothers work in finance: one runs a small advisory practice registered with his state, and the other works at a firm that is only a broker-dealer. They argue over whether the SEC's Marketing Rule, Rule 206(4)-1, covers their websites. The SEC compliance checklist in Anthropic's Claude for Financial Advisors plugin (rules as of July 2026) gives each a different answer. The state-registered adviser is subject to Section 206, the antifraud duties, while his state's own advertising rule governs his advertising. The Marketing Rule's checks therefore run for him only as a proxy, a stand-in, and the CCO (chief compliance officer) should check the state's rule. The broker-dealer-only firm is governed by FINRA 2210 and Reg BI; neither the Marketing Rule's checks nor Section 206 applies to it.